A business's catalog, cart, order and policy systems become usable by a customer-facing agent once the deployment implements `StorefrontBackend` over them. That agent can then search and compare, make plans, fill a cart, handle order and policy questions, and keep track of what the customer has told it. Five skills stored in `shopping-agent/skills/` make up its flows. This is the shopping agent of Claude Commerce Agents, found in anthropics/commerce-agents.